**Q: I'm building the error table for our Claude API client. A colleague mentioned some codes starting with "cmek" on file downloads. What are they exactly, and what status do they carry?**

There are two: `cmek_key_disabled` and `cmek_key_network_blocked`. The Download File endpoint of the beta Files API, `GET /v1/files/{file_id}/content`, can return either one, and both come with HTTP status 400.

Since they share a status with each other and with `file_not_downloadable`, `organization_on_hold` and `claude_code_key_creator_not_member`, key your table on the code string. The Claude API places that string in `error.details.error_code` in the response body.